A hobbyist making a Windows viewer for his chess club's video sessions has computed red, green and blue for every pixel and now wonders in what order to write them out. The YUV-to-RGB example for the Zoom Video SDK on Windows, found in the partner-built Zoom plugin of anthropics/knowledge-work-plugins, stores converted pixels in BGR order, which it labels the Windows format. Each pixel takes three bytes, starting at offset `yIndex * 3`, where `yIndex` is the pixel's position `y * width + x`. Blue goes first, then green, then red, even though the buffer is named `rgbBuffer`:

```cpp
int rgbIndex = yIndex * 3;
rgbBuffer[rgbIndex + 0] = (unsigned char)B;
rgbBuffer[rgbIndex + 1] = (unsigned char)G;
rgbBuffer[rgbIndex + 2] = (unsigned char)R;
```